**How to keep Jira Cloud dynamic webhooks running**

The jira plugin in the anthropics/claude-tag-plugins repository, a set of plugins that connect @claude to SaaS services, includes a jira-api skill with a Jira Cloud REST API endpoint reference. That reference covers webhooks with three endpoints, which map onto four practical steps.

1. Check how you authenticate. The endpoint `/rest/api/3/webhook` accepts `GET`, `POST` and `DELETE` and handles dynamic webhooks, meaning those registered by OAuth2 or Connect apps. A Basic-auth API token cannot use it. With that kind of credential, webhooks are set up in the site admin UI.

2. Plan for expiry. Dynamic webhooks auto-expire after 30 days. An app extends the expiry by calling `PUT /rest/api/3/webhook/refresh`.

3. Look for delivery problems. `GET /rest/api/3/webhook/failed` returns recent failed deliveries.

4. Record issues by a durable identifier. When an app keeps track of the issues it handles, it can refer to each one by key, such as `PROJ-123`, or by numeric `id`, and most endpoints accept either form. The reference notes that a key can change if the issue is moved between projects, while the numeric `id` is stable.

The three webhook endpoints together:

```
GET/POST/DELETE /rest/api/3/webhook
PUT             /rest/api/3/webhook/refresh
GET             /rest/api/3/webhook/failed
```

All of these paths are relative to the site's base address, for example `https://your-domain.atlassian.net`.